**A colleague insists the forwarding call in Anthropic SDK middleware is `next(request)` everywhere. True?**

That exact form is TypeScript's, and the other languages differ. Middleware passes the request along by calling the next handler, which is the next middleware or, for the last one, the step that sends the request with the HTTP client. The call in each Anthropic SDK language is:

- Python: `call_next(request)`
- TypeScript: `next(request)`
- C#: `next(request, cancellationToken)`
- Go: `next(req)`
- Java: `nextClient.execute(request, requestOptions)`
- PHP: `$next($request)`
- Ruby: `call_next.call(request)`
- Rust: `next.run(request)`

C# and Java each take a second argument alongside the request. Whichever language you use, return that call's response or a replacement for it.